**I assumed OAuth Client Credentials was the MCP option for companies. We want one access policy for all employees, so that's what we pick, right?**

No, that extension is meant for machine-to-machine cases such as daemons, CI/CD pipelines and server-to-server integrations. For your goal, the recommended Model Context Protocol (MCP) authorization extension is Enterprise-Managed Authorization.

It is the recommended choice in two scenarios: enterprise employees accessing MCP servers at work, and enforcing MCP access policy across an entire organization. Enterprise-Managed Authorization centralizes control in your identity provider (IdP), and employees reach MCP servers through that IdP. The MCP clients your employees use must explicitly support the extension, because it is never active by default.